A product manager asks Claude Code to pull data through a connected MCP server that needs a login. Claude hands him a link, he signs in through his browser, returns to the terminal, and is surprised to find a question waiting with "No" highlighted. He wonders whether the login failed.

The question is a deliberate step. Claude Code 2.1.353 (December 18, 2026) changed MCP sign-ins that begin from a link given by Claude: once the browser part is finished, Claude Code asks the user to confirm, and No is the choice selected at first. To accept the sign-in, he has to move off No before answering.

Some sessions are unable to ask such a question. The same release made those sessions send the user to the `/mcp` command instead.